**Sandbox settings for Bash and PowerShell commands in Claude Code**

`sandbox.enabled`, `sandbox.failIfUnavailable`, `sandbox.allowUnsandboxedCommands`, `sandbox.network.allowManagedDomainsOnly` and `sandbox.network.allowedDomains` are the five managed settings keys that restrict Bash and PowerShell commands in Claude Code. These commands count as an egress path, meaning a route that can carry session content off a machine. Two OpenTelemetry events record activity on this path. `tool_decision` shows whether a tool call was allowed or denied and where the decision came from, and `tool_result` covers commands that were executed.